A platform architect's long-running assistants resend the same instructions and background on every step, and the bill keeps growing. Some of that text is identical for all customers, some belongs to one company, and some to one person.

Dust, an AI agent platform that uses Claude, faced higher token consumption once its agents ran longer. To offset it, Dust worked with Anthropic's Applied AI team to optimize prompt caching, which reuses repeated context. They landed on a three-tier structure. The first tier holds globally shared instructions, cached for an hour. The second holds workspace context and the third holds per-user context, both cached on shorter windows. Anthropic's Dust case study gives the one-hour figure for the shared tier but no exact durations for the other two.